**I'm new to this. Can someone give me a curl command that cancels a batch on the Claude API? I don't know what to put in the body.**

Nothing goes in the body. Canceling a Message Batch is an empty POST, with the batch identified in the URL:

```bash
curl https://api.anthropic.com/v1/messages/batches/$MESSAGE_BATCH_ID/cancel \
    -X POST \
    -H 'Content-Length: 0' \
    -H 'anthropic-version: 2026-10-21' \
    -H "Authorization: Bearer $ANTHROPIC_API_KEY"
```

Set `MESSAGE_BATCH_ID` to your batch's ID and `ANTHROPIC_API_KEY` to your API key, which this command passes as a bearer token in the `Authorization` header. The `Content-Length: 0` header declares the empty body. You can run it any time before the batch's processing ends, and a 200 response returns the `MessageBatch` object.